Insurance claims appeals processing is a Claude use case on Anthropic's healthcare solutions page. Anthropic notes that denied claims cost time and money for everyone, and says Claude helps providers build stronger appeals and helps payers process them faster. The accompanying sample, built on illustrative data, reviews an appeal for a lumbar spinal fusion at L4-L5. It sets each policy criterion beside its evidence and ends with the line "Generated by Claude | Requires reviewer sign-off before member notification."